Two engineers at a payments startup disagree about which criteria should decide their choice of model, and one of them asks how a bigger financial company made the call. According to Anthropic's case study, the cryptocurrency exchange Coinbase chose Claude for three reasons: performance, multi-cloud flexibility, and robust security features. Varsha Mahadevan, Senior Engineering Manager at Coinbase, described the evidence behind the decision: "Claude outperformed all competitors in our internal tests, making it the top choice for our needs. Its performance and availability in AWS Bedrock and Google Cloud were key in our decision." The comparison Mahadevan cites is Coinbase's own internal testing, and being offered on both of those cloud platforms counted alongside the test results.